A product manager for an online workshop company is listing requirements: broadcast sessions to YouTube, show captions as people talk, split attendees into small groups, and let them draw together. Her development team writes in C#, so she also asks whether they can use the library at all.

The Zoom plugin's `video-sdk/windows` skill lists matching capabilities for the Zoom Video SDK for Windows. Live streaming goes to RTMP endpoints such as YouTube. Live transcription provides real-time speech-to-text. Subsessions supply breakout rooms, and the whiteboard offers collaborative drawing, with annotations available on screen shares. The SDK also includes in-session chat and command channels for messaging. Although it is a C++ library, the skill says C# integration is available through a C++/CLI wrapper for .NET applications, which answers her team's language question.